After a rough holiday season, the manager of a bakery searches her inbox for the word "disappointed" and finds almost nothing. She knows customers were upset about late cake orders, so the empty result puzzles her.

An explanation appears in the gotchas file of the review-reputation skill, part of Anthropic's Small Business plugin. That file, a list of mistakes for Claude to avoid, warns that a Gmail keyword list can be too narrow because customers don't use standard complaint keywords. A 1-star experience often surfaces as "took forever" or "never again" rather than "disappointed."

A customer who waited too long for a cake may have written that the order took forever, and a search for the formal word would miss that email. The skill therefore directs Claude to the full seed list of search terms in its `sources.md` file, which includes both everyday phrases.